Five developers at Kofi's agency use Claude Code on one repository. Kofi wrote a script that scrubs keys from shell commands, and he has been sending it around in chat with setup notes. Two colleagues never installed it.

Registering the script as a hook in the project solves the distribution problem. A hook is code that Claude Code runs at a fixed point in its loop, and hooks are registered in a settings file. Once Kofi puts this one in `.claude/settings.json` and commits it, the team shares it. This entry runs the script before Bash tool calls:

```json
{
  "hooks": {
    "PreToolUse": [
      {
        "matcher": "Bash",
        "hooks": [
          {
            "type": "command",
            "command": "${CLAUDE_PROJECT_DIR}/.claude/hooks/redact-secrets.sh",
            "args": []
          }
        ]
      }
    ]
  }
}
```

He saves the script as `.claude/hooks/redact-secrets.sh` and makes it executable with `chmod +x`.